"How do I know this test isn't just decoration?" asks the author of a board-game rules referee on `claude-sonnet-5-5`. It is meant to catch her code altering earlier history, which makes thinking blocks fail the Claude API's prefix check with a 400 saying a block is bound to a different conversation.

A test earns trust once it has been seen failing. Through her own code, she runs a session that makes Claude think, then changes something deliberately, such as adding a `system` prompt on the third request only. She sends the beta header `thinking-binding-controls-2026-08-01` and `prefix_mismatch_behavior: "drop_block"` so the invalid blocks are listed.

Next she takes that change out, switches to `"error"`, and runs real sessions. They should compact, add tools late, change instructions, switch models, or resume, because plain turns never reach the code that does those things.